Staff at an auction house keep a browser tab open all day to see whether the agent writing lot descriptions has stopped. Their developer wants a chat message to arrive when a run needs a person.

Claude Managed Agents (beta) sends webhooks for this. She subscribes to three:

| Webhook | Meaning |
| --- | --- |
| `session.status_idled` | The session went idle, for example to wait for approval |
| `session.budget_reached` | The session reached a budget |
| `session.status_terminated` | The session terminated |

`session.status_idled` fires each time a session goes idle, for any reason, so it does not always mean that an approval is pending. Her handler should verify the signature on each delivery before posting to chat. A delivery can be missed, so she also lists sessions on a schedule and checks the idle ones.